Choosing a chart for a Claude for Legal dashboard depends on the data. Findings, issues and flags are counted by severity in a bar chart called a risk distribution. Open-source software licenses, contract types and matter categories are counted by type in a pie or stacked bar, the category breakdown. Renewal registers, deadline trackers and closing checklists put dates in order on a timeline, drawn as a Gantt-lite chart or a sorted table. These three options are the ones listed in Anthropic's Claude for Legal dashboard template.